**Raising the effort level in Claude Code**

A higher effort level is the remedy Lydia Hallie recommends when Claude's mistake came from not doing enough work. Effort level is the Claude Code setting that governs how much Claude reads, verifies and pushes through on a request. Her July 7, 2026 article lists the telltale failures: skipping a file, not running the tests, or not double-checking its work. The advice matters most when the user had selected an effort level below the model's default.